A Skill with no versions is a state left over from the Claude API's `skills-2025-10-02` beta, which allowed deleting a Skill's only version. Such a Skill has no current version to return. After migration off the beta header, `GET /v1/skills/{skill_id}` answers with a 400 error for it, and list responses leave it out. Both effects last until a version is uploaded to the Skill. Deleting the Skill remains possible in the meantime.